A long run of digits like `"1759178010641129"` in a Skill's `latest_version` field is an epoch-microsecond string from the `skills-2025-10-02` beta of the Claude Skills API. Drop that header, and Agent Skill versions are addressed by version ID instead. Any `skill_version_`-prefixed IDs you saved from the beta remain usable as input, and `GET /v1/skills/{skill_id}/versions/latest` fetches the newest version in one step. The identifiers that URLs and the `latest_version_id` field now carry start with `skver_`.